Seeing exactly which API requests the Anthropic Terraform provider sends, and which responses come back, requires provider logs. One environment variable enables them for all requests and responses. The command below captures the traffic from an apply in `provider.log` by setting that variable, `TF_LOG_PROVIDER`, to `DEBUG`:

```bash
TF_LOG_PROVIDER=DEBUG terraform apply 2> provider.log
```